An online language school keeps a spreadsheet of trial runs so that its teachers can compare lesson drafts from different models. Each row records the reply's identifier, its object type, when it was created and which model wrote it. The developer is about to try Claude with the existing OpenAI Python SDK code and wonders whether those four columns will go blank.

They will stay filled. The Claude API's OpenAI SDK compatibility layer, meant mainly for testing and comparing model capabilities, fully supports the top-level response fields `id`, `object`, `created` and `model`. The row-writing code reads them as before once the base URL, key and model name are changed.

```python
import os
from openai import OpenAI

client = OpenAI(
    api_key=os.environ.get("ANTHROPIC_API_KEY"),
    base_url="https://api.anthropic.com/v1/",
)
response = client.chat.completions.create(
    model="claude-opus-5-6",
    messages=[{"role": "user", "content": "Draft a lesson on greetings."}],
)
print(response.id, response.object, response.created, response.model)
```